A performance-critical Linux app that displays Zoom raw video is pointed to SDL2 or OpenGL. One that must also run on other platforms is pointed to Qt + libyuv, and a simple app to libyuv alone, which handles the YUV-to-RGB conversion. This matching of app type to rendering tool is the advice of the Linux Video SDK guide in the Zoom plugin for Claude, found in the knowledge-work-plugins repository from Anthropic.